**Reading the server values file before a Kubernetes backup test**

On Kubernetes, testing a database backup of self-hosted Claude Managed Agents starts from one setting: the connection string. Look for it in `migrate.database.url` in the server values file, and use `database.url` only if that isn't set. The string names the database and the role, written below as `<database>` and `<role>`.

Those two names define the scratch database that receives the backup. A database administrator connects to the `postgres` database and runs:

```sql
CREATE DATABASE <database>_restored OWNER <role>;
```

The same string, edited in three ways, becomes the target of the load:

- The database name changes to `<database>_restored`.
- Any password is left out, because the command prompts for it.
- Any certificate path points at a copy on the machine that runs the command.

The load decrypts the backup with the `age` encryption tool (version 1.4.0 or later) and pipes the result into `pg_restore`, whose major version must match the database server's:

```bash
age -d -i cma-backup.agekey cma_server-<old-version>.dump.age \
  | PGSSLMODE=require pg_restore -d '<connection-string-for-restored-database>' --no-owner --exit-on-error
```

Both file names are placeholders for the paths of your backup key and your backup. The Docker Compose procedure uses the same `age -d -i` step and the same `--no-owner --exit-on-error` flags.

The deployment keeps running throughout, and a load with no error means that the backup passes. The administrator then drops the scratch database. It must never have a server started on it: that server would run the backup's unfinished turns again and call your inference provider and MCP servers, and in a deployment that uses the Files API it could also delete stored files.